**One tool to confirm every time**

Dana plans conferences and runs most tasks in Auto mode, where a safety classifier reviews Claude's calls. She wants to confirm each venue booking herself, so she switches the whole task to Manual whenever a booking comes up.

Claude Desktop on 3P has a narrower control. In version 20.12914.0 or later, where Auto mode is available, a user can set an MCP tool that has no entry in the administrator's `toolPolicy` to **Always ask** on the server's page. Dana sets this for the booking tool. Claude then asks before each call to it, also in Auto mode and in bypass permissions mode, the mode that skips approvals.

Her scheduled tasks are affected as well. A scheduled run that calls the tool waits for her, unless she has allowed the tool for that task.